**How does contract review work in the Legal plugin for Claude?**

You run this command:

```
/review-contract
```

It goes through a contract clause by clause and compares it with the negotiation playbook that your organization has configured, meaning its standard positions, acceptable ranges and escalation triggers. The review comes with GREEN/YELLOW/RED flags and specific redline suggestions (proposed edits to the text). The Legal plugin's listing also describes a skill named review-contract, which flags deviations from the playbook, generates redlines and provides business impact analysis. Vendor agreements and customer agreements are among the uses it gives for that skill. All outputs should be reviewed by licensed attorneys, according to the listing.